# Rollout review: an `anthropic`-format gateway for the Claude Office add-ins

An IT team plans to deploy Claude for Excel, PowerPoint, Word, and Outlook through an LLM gateway set to `gateway_api_format: anthropic`. The reviewer comments on three lines of the plan.

> "The gateway serves Claude Sonnet 4.6. We signed in successfully, so all four apps are covered."

This needs to change. Claude Sonnet 4.6 is enough for the add-in to connect, but Outlook doesn't support it, so the sign-in test says nothing about mail. Outlook accepts fewer models than the other three apps: Claude Opus from version 4.7 or Claude Sonnet from version 5. Adding a newer model from some other family would not satisfy it either.

> "If users see 'Enter model name', they type any Claude model ID."

Manual entry suits only one of two cases, and both display the same note about not retrieving the model list. When the `GET /v1/models` response has no Claude models in it, the team may either repair the list or hand out an ID to enter. When the response does include Claude models, the screen appears because the add-in's test requests to them failed. An ID that isn't on the list gets replaced by the add-in, so typing one usually won't help. The team has to correct the list or let the user's token call those models.

> "We will publish one ID for manual entry."

Pick it with Outlook in mind. An Outlook user's entry has to meet two conditions: Outlook supports the model, and this gateway serves it. The example on Outlook's "Enter model name" screen is a supported model, which meets the first condition. The team still has to confirm the second.